**The `/claude-api` command and Claude Opus 5.6 prompts**

`/claude-api` is a command in Claude Code that can update an application's prompts for Claude Opus 5.6. The example invocation names the target model, `claude-opus-5-6`, points to the model's prompting guide, and limits the edits to behavior that the developer confirms:

```text
/claude-api update my prompts for claude-opus-5-6 using https://platform.claude.com/docs/en/build-with-claude/prompt-engineering/prompting-claude-opus-5-6. Only fix behavior that I confirm.
```